**What comes back after archiving a Managed Agents session thread**

After a thread of a Managed Agents session (Claude API beta) is archived successfully, the caller receives the whole thread record with status code 200. It holds identifiers (`id`, `session_id`, `parent_thread_id`, `workflow_run_id`), timestamps (`created_at`, `updated_at`, `archived_at`), the resolved `agent`, the execution `status`, timing figures in `stats` and cumulative token counts in `usage`. Its `type` field reads `"session_thread"`. This `BetaManagedAgentsSessionThread` object is the return value of Archive Session Thread.